Fast mode in self-hosted Claude Managed Agents can stop taking effect after an upgrade from 0.16.0 or earlier. The affected agents are those that use it with Claude Opus 4.8, or with any model on Amazon Bedrock, Microsoft Foundry, or a `bedrock-invoke` model gateway. Unless they're updated to meet the fast mode requirements, existing agents run at standard speed with no error. You also can't save such an agent or override a session's model with fast mode.